The office manager who administers Claude for an accounting practice tried to turn on automatic access to a connector, and the vendor's sign-in service said no. Before emailing the vendor, he wants to say more than "it didn't work."

Claude's Compliance API keeps the detail. In `GET /v1/compliance/activities`, the `mcp_server_managed_auth_issuer_registered` activity covers a request that an MCP server's authorization server trust an identity issuer for enterprise managed authorization (auto-connect). Beside `outcome` sits `result_code`, a more specific code.

With outcome "success", the code is simply "success". With outcome "refused", it is one of three: "access_denied", when the authorization server refused the request as not permitted; "issuer_in_use", when it reported that the issuer is already registered; or "authorization_server_rejected" for any other refusal. The first two are error codes that the authorization server itself returned, which makes them useful to quote in his email.